**Q: Am I right that the RevenueCat plugin's product command in Claude Code handles more than subscriptions? I also sell one-off items.**

Yes. In the RevenueCat plugin for Claude Code, the `/rc:create-product` slash command guides you through creating three kinds of products: subscriptions, consumables, or one-time purchases. Your one-off items are therefore within its scope along with any recurring plans.

The plugin's Claude marketplace listing gives a subscription as its example. This prompt creates a monthly subscription:

```
/rc:create-product subscription monthly
```

Afterward, the plugin's `/rc:status` command can show you an overview of the project, with counts and health indicators for apps, products, entitlements, and offerings.